**Signing in to other apps with a Claude account**

A Claude account can serve as the login for third-party apps, both for creating an account and for returning to it, which leaves a person with one less login to manage. The feature is in beta, and only some apps offer it. It requires a Claude account, though someone without one can create it at the login prompt.

Nothing passes to the app until the user has seen an approval page listing what the app wants. Up to four items can appear there:

- **Confirm your identity:** an ID that only this app receives, along with when and how the user last logged in to Claude.
- **Share your email address:** the address and whether it is verified.
- **Share your name:** the full name on the Claude account.
- **Let (app) keep this access without you signing in again:** permission to check the current name and email address later, until the user unlinks the app or the access expires.

The approval is given at every sign-in, and that repetition is expected.

Chats, projects, files and memory are not shared by approving a sign-in. The credentials used to log in to Claude, such as a Google password or a login link, are never visible to the app. One exception matters: when the user also connects the app to Claude, Claude can send it information from chats.

The sign-in confirms identity and does nothing more. An app can't use Claude on the user's behalf, draw on their Claude plan, or bill them through Claude, and whatever it charges is billed separately. Linked billing is a different feature, in which an administrator pays for an app's Claude usage from a Claude Console organization.